Priya, a backend developer, allowed Claude Code to fetch from her company's site, yet requests to `api.example.com` still asked for approval. She swapped her rule for a wildcard version, and then the main site at `example.com` began prompting instead.

Each of her WebFetch permission rules covers a different set of hostnames. `WebFetch(domain:example.com)` matches `example.com` only. `WebFetch(domain:*.example.com)` matches any subdomain at any depth, such as `api.example.com` or `a.b.example.com`, but it leaves out `example.com` itself. To cover the domain together with its subdomains, Priya needs both:

```json
{
  "permissions": {
    "allow": [
      "WebFetch(domain:example.com)",
      "WebFetch(domain:*.example.com)"
    ]
  }
}
```

The second rule contains a wildcard, and wildcards in `WebFetch` rules match fetches only in Claude Code v2.1.172 or later.